When a user of the Allium blockchain data plugin for Claude wants a dashboard made from Allium Explorer queries, wants an existing one edited, or wants one laid out, the listing assigns the work to a specific component. It relies on `set_dashboard` for both building and updating Explorer dashboards, and it appears in the plugin under the name `dashboard-design`.